**What does Claude's Shared chats list actually show? Mine just says "No shared content found."**

That message means you have no shared chat snapshots at the moment, so there is nothing to list.

The Shared chats modal, which you open from Settings > Privacy by clicking "Manage" next to Shared chats in the Your data section, lists your previously shared chats. For each one it gives three things: the chat's title, the date it was shared, and its link. That lets you review and reopen the content you've shared. With no snapshots to display, the modal shows "No shared content found." instead.